A founder has a working demo that tracks who attends her customers' Zoom workshops, and she asks her contractor what must change before real users rely on it. One item is where meeting data lives. The demo copies the meeting-events webhook example from the partner-built Zoom plugin in anthropics/knowledge-work-plugins, which keeps meeting state in an in-memory `Map` keyed by meeting ID. The example's own comment says to use a database in production.

```javascript
// Store meeting state (use database in production)
const meetingState = new Map();
```

Every handler goes through this one structure. The handler for `meeting.started` writes an entry with `meetingState.set`, the handlers for participants joining, participants leaving and the meeting ending read it with `meetingState.get(meetingId)`, and post-meeting processing removes it with `meetingState.delete(meetingId)`. Those calls mark the places where a database would take over.